The product lead for a language-tutoring app wants every button and video tile on the lesson screen to follow the company's own design, and he wants the screen to react as students join and leave. He asks whether the Zoom plugin in Anthropic's `knowledge-work-plugins` repository has anything for that kind of Android build.

It does. The `zoom-video-sdk-android` skill states its purpose in the description field of its frontmatter, the metadata block at the top of its `SKILL.md` file:

```yaml
description: |
  Zoom Video SDK for Android native apps. Use when building custom Android video experiences
  with full UI control, session tokens, raw media options, and event-driven participant state.
```

His design requirement corresponds to full UI control, and the screen that reacts to students corresponds to event-driven participant state. The description names two further topics, session tokens and raw media options.